Pipe17 is a connector listed in the Claude marketplace. It gives Claude access to the Pipe17 platform, so that a user can search, analyze and act on the orders, inventory and fulfillments kept there. The listing describes Pipe17 as "the connected OMS for brands and 3PLs," where OMS stands for order management system and a 3PL is a third-party logistics provider.